**Q: I passed one variable through `env` in my TypeScript agent and suddenly `PATH` seems to be gone. Doesn't it merge with my environment?**

It doesn't. The TypeScript Agent SDK's `env` option defaults to `process.env`, but once you set it, it replaces the subprocess environment instead of merging. Spread `process.env` to keep inherited variables like `PATH`:

```typescript
import { query } from "@anthropic-ai/claude-agent-sdk";

for await (const message of query({
  prompt: "Hello",
  options: {
    env: {
      ...process.env,
      YOUR_VAR: "value",
      CLAUDE_AGENT_SDK_CLIENT_APP: "my-app",
    },
  },
})) {
  console.log(message);
}
```

The `CLAUDE_AGENT_SDK_CLIENT_APP` entry identifies your app in the User-Agent header; `"my-app"` is a placeholder. If a value you pass still doesn't take effect, look at your settings files, because a settings file's `env` block can override the values given in this option.